**Which PowerShell runs the status line on Windows**

PowerShell 7 is not the shell that executes a status line script for Claude Desktop on third-party (3P), so write the script for the one that does. The status line shows the first non-empty line printed by a program you install, and on Windows that program can be an `.exe` file or a `.ps1`, `.cmd`, or `.bat` script. When you choose `.ps1`, the shell Claude Desktop uses is Windows PowerShell.